**Why are there no source references in my answers?**

*I'm passing `search_result` blocks to the Claude Messages API with a source and title filled in. I thought citations came automatically with that block type, but none show up.*

Citations start out disabled for search results, so supplying a source and title isn't enough. Turn them on explicitly by adding a `citations` object to the block:

```json
{
  "type": "search_result",
  "source": "https://docs.company.com/guide",
  "title": "User Guide",
  "content": [{ "type": "text", "text": "Important documentation..." }],
  "citations": { "enabled": true }
}
```

With `citations.enabled` set to `true`, Claude adds citation references to the text blocks of its response that rely on that result. Apply the setting to every search result in the request, since mixed settings cause an error.